A 400 from HubSpot during staging can mean that a post's date has already gone by. In one worked example, a calendar is built on April 1st, the owner approves it on May 15th, staging proceeds without a check, and the post for "April 30th 10:00 AM" fails. The cause is a `scheduledAt` in the past, which HubSpot refuses with a validation error. That account of HubSpot's behavior comes from the social-content-engine skill, part of Anthropic's small-business plugin.